Subtitles have to fit on screen, so a video-streaming startup wrote a prompt asking Claude to shorten long lines of dialogue. By mid-July 2024 the developer had a prompt she liked and almost nothing to try it on, because the studio hadn't yet delivered any transcripts.

Automatic test case generation filled that gap. Starting July 9, 2024, the Developer Console could automatically generate test cases for a developer's prompts, using Claude to produce them. A test case here is an example for checking how a prompt performs.

She could bring her subtitle-shortening prompt to the Developer Console and have Claude generate test cases for it automatically instead of waiting for transcripts or making up dialogue herself. The same July 9, 2024 release also added an output comparison mode for viewing outputs from different prompts side by side.